**Q: What should we check before adding AI agents to our team?**

Five things, according to the organizational checklist in Claude Academy's course "Building Effective Human-Agent Teams", which assesses readiness for multiplayer AI (agents taking part in a team's work):

1. Can people and agents find what they need in open, searchable places instead of private documents and DMs?
2. Has the team recorded in writing who owns what, counting the agents?
3. Does each teammate, human or agent, have the tools its job requires?
4. Can a rubric, a test, or a second agent check an agent's key work before a person looks at it?
5. Does a written north star, a clear goal, exist that everyone can point to?